Sessions that are already running in a Slack channel or workspace are told when a new set of access is attached there. After a Claude Enterprise organization uses the beta Claude Tag API to attach a Bundle (the name for such a set), whether to a channel or to a workspace, those sessions learn that their access has changed. The message comes from Claude Tag.